**Q: What cleanup does `analyze_citeseq` do before it trains anything?**

`analyze_citeseq`, the CITE-seq pipeline function in the totalVI reference of the scvi-tools skill (Anthropic's Bio-Research plugin), starts by keeping only cells present in both the RNA and protein data. It then puts the protein matrix in `obsm["protein_expression"]` and the protein names in `uns["protein_names"]`. For quality control, it flags mitochondrial genes by the prefixes MT-, mt- and Mt-, which cover human and mouse, keeps cells with `pct_counts_mt` below 20, and keeps genes found in at least 3 cells. The key lines:

```python
common_cells = adata_rna.obs_names.intersection(adata_protein.obs_names)
adata = adata_rna[common_cells].copy()
adata_protein = adata_protein[common_cells].copy()

sc.pp.calculate_qc_metrics(adata, qc_vars=['mt'], inplace=True)
adata = adata[adata.obs['pct_counts_mt'] < 20].copy()
sc.pp.filter_genes(adata, min_cells=3)
```